**The off-limits list**

An off-limits list names the parts of a Claude app's prompt or code that an eval hill-climb (repeated rounds of change and re-measurement against a fixed eval) must leave alone. The `/claude-api hillclimb` workflow treats it as a hard constraint: listed items stay untouched even when editing them looks likely to help. The list is requested even from a user who sets the scope to "whatever moves the target", because something nearly always has to stay fixed. Typical entries are a compliance disclaimer, a tone requirement or a contractually required tool.